To keep Claude away from certain sites while it retrieves pages, name them in the web fetch tool's `blocked_domains` list. To do the reverse and permit only a fixed set, such as `["example.com", "docs.example.com"]`, use `allowed_domains`. The Claude API accepts one of these lists or the other on a web fetch definition, but not both at once. An exclusion looks like this:

```json
{
  "type": "web_fetch_20250910",
  "name": "web_fetch",
  "blocked_domains": ["private.example.com"]
}
```